# Comparison: disable, revoke, delete and archive in the Claude API

Organization resources in the Claude API's beta reference come with different verbs for switching off, deleting or archiving. The table compares the actions for API keys, external key configs and federation issuers, the last being a resource of workload identity federation.

| Resource | Action | Request |
|---|---|---|
| API key | Disable | `POST /v1/organizations/api_keys/{api_key_id}/disable` |
| API key | Revoke | `POST /v1/organizations/api_keys/{api_key_id}/revoke` |
| External key config | Delete | `DELETE /v1/organizations/external_keys/{external_key_id}` |
| Federation issuer | Archive | `POST /v1/organizations/federation_issuers/{federation_issuer_id}/archive` |

API keys offer a choice between a temporary and a permanent action. Disabling keeps a key off until it's enabled again, and `POST /v1/organizations/api_keys/{api_key_id}/enable` is the call that switches a disabled key back on. Revoking is permanent. The endpoint's description reads: "Turn an API key off for good. This can't be undone."

Only the external key config row uses the `DELETE` method. Its path is the one that retrieves a config too: `GET /v1/organizations/external_keys/{external_key_id}` returns a single external key config in the caller's organization by ID, so the method alone separates reading from deleting.

A federation issuer is archived with a `POST` to its `/archive` path. Without that suffix, `/v1/organizations/federation_issuers/{federation_issuer_id}` retrieves the issuer on `GET` and updates it on `POST`. These three issuer calls carry a credential condition, an OAuth access token that has the `org:admin` scope.